Getting content from a known URL, searching the web, and producing a file are separate jobs in Claude Code, each assigned to its own built-in tool. When the address is specified, Claude uses `WebFetch`. When a web search is needed, it uses `WebSearch`. Creating or overwriting a file goes to `Write`, which is distinct from `Edit`, the tool for targeted changes to specific files.